Belonging to several Claude organizations raises the question of whose in-house address a person sees for access, seat, and feature questions. The answer depends on the organization that person is using at the moment. On Team and Enterprise plans, that current organization's internal help contact is the one shown to them in Settings > Account.